**I set monthly limits on a repository for both Claude Code Review and PR Steward. I can treat both as hard ceilings, correct?**

Not for PR Steward. The two have separate repository limits and respond to them in different ways.

Claude Code Review looks at what remains and skips paid reviews once there's too little left to cover one. PR Steward pauses or stops, but it can spend beyond its limit before that happens. When you choose the amount for the **Steward** field, allow for the possibility that actual spend ends up above it.

Both limits are set by an Owner, in US dollars at list price before discounts, and spend resets on the first of each month (UTC).